Turning on **Send file content** adds the file's content to the file frame, the request that an Inference hooks file check (beta, Claude Enterprise) sends to an organization's AI security server for a claude.ai upload. With the setting off, the content is left out, while the file's metadata and sensitivity labels are still in the frame. That is why security teams can check Microsoft Purview sensitivity labels (MIP labels) without inspecting the full file.